**"I never turned on web lookups, so why did it search?"**

While testing a wedding seating-chart planner on the Claude API, a developer notices that the agent looked up a venue online. She added a single line for built-in tools and expected to switch on each ability afterward.

That line was `"type": "agent_toolset_20260401"`, the value that attaches the built-in toolset when you create an agent in Claude Managed Agents (beta). The toolset works on an opt-out basis: including it enables `bash`, `read`, `write`, `edit`, `glob`, `grep`, `web_fetch` and `web_search` together. To remove the search, she opts out of it explicitly:

```json
{
  "type": "agent_toolset_20260401",
  "configs": [
    { "name": "web_search", "enabled": false }
  ]
}
```

Amazon Bedrock is the exception to "everything on," because web fetch and web search are not available on that platform.